**No open or closed value to load**

An airline's data engineer designs a table for employees' desktop Claude conversations with a required column reading "open" or "closed". The first load fails because nothing in the response fills it.

The Compliance API, available to Claude Enterprise organizations, calls these conversations local sessions. They carry `updated_at` but no `status` field, because a local session has no lifecycle status on the server. What Anthropic captures is the series of Claude API calls, also called inference calls, that the client makes during the session. Retention is applied to each captured call on its own, and retention is what decides whether the session is visible.

The engineer should drop the column and store `updated_at`, the timestamp of the session's last call, as the indicator of recent activity.